**I submitted a Message Batch with the wrong prompt and it's already running. I assumed you can only cancel before it starts. Am I stuck?**

No. In the Claude Message Batches API, a batch can be canceled at any time before its processing ends, so a batch that is partway through is still eligible. The cutoff is the end of processing, not the start. Call `POST /v1/messages/batches/{message_batch_id}/cancel` with your batch's ID.

Expect the stop to be less than total. After you initiate cancellation, the batch moves to a `canceling` state, and the system may finish in-progress requests that are non-interruptible before it finalizes the cancellation. Some requests with the wrong prompt may therefore still run to completion.